Before his colleagues install a Claude add-on, Deepak, an IT administrator at a property management firm, wants to know who stands behind it. The leasing team has asked for a plugin that helps with Canva flyers, and he asks whether anyone has confirmed who the maker is.

The plugin they want is Canva Design Skills - Automations.app, made by Automations.app. Its page in the Claude marketplace has a field called Developer tier, and the value shown there is Verified. The marketplace explains the label this way: "Verified plugins come from developers whose identity Anthropic has verified." That answers Deepak's question: Anthropic has verified the identity of the developer of this plugin. The explanation he reads is about the developer's identity, and the page offers a "Learn more" pointer beside it.